# Decision guide: who approves and who gets the escalation

A team using Anthropic's `ai-governance-legal` plugin (claude-for-legal repository) keeps its routing rules in the AI Governance Practice Profile, the Markdown file that the cold-start-interview skill writes. The approvers and roles below are template placeholders, which the interview replaces with the team's own answers.

**Is the use already recorded?** Check the use case registry, a table extracted from the interview and extended as new use cases arise. It shows each use case, its approval status, its conditions or requirements, and the reason for any "Never". Check also the separate "Red lines" list of automatic nos, which apply regardless of framing and each carry a reason.

**Which tier does it fall in?**

| Tier | Placeholder approval path | Example uses | Escalate when |
|---|---|---|---|
| Standard | Team approval or department head | Internal productivity tools, assistive drafting | Ambiguous risk tier |
| Elevated | Legal / privacy review required | Customer-facing AI, HR use cases, data-heavy tools | Outside approved categories |
| High | C-suite or board level | Consequential automated decisions, biometric, new AI product launch | New consequential AI product, biometric, automated adverse decision |

**Is it something other than a new use case?** The escalation matrix covers six issues, giving for each who handles it, who it escalates to and when. Three rows are the tiers above. A vendor AI incident escalates on data exposure or a model failure affecting customers. Employee AI misuse escalates on a policy violation with legal exposure. A regulator inquiry always escalates, and its placeholder reads "GC + you immediately".

**Who holds the roles?** The same Governance team and escalation section names the team, the vendor relationship owner and the AI risk owner, who may be the CISO, CPO, GC or a dedicated role.